# Troubleshooting beta organization calls in the Anthropic Go SDK

These entries cover beta methods under `client.Beta.Organization` in the Anthropic Go SDK.

**The compiler rejects an extra argument on the Claude Code managed settings configuration call.** Neither `Get` nor `Update` on `ClaudeCode.ManagedSettings.Configuration` takes an ID. Pass only the context and the params struct:

```go
// params is an anthropic.BetaOrganizationClaudeCodeManagedSettingConfigurationUpdateParams
cfg, err := client.Beta.Organization.ClaudeCode.ManagedSettings.Configuration.Update(ctx, params)
```

`Update` is a POST and `Get` is a GET to /v1/organizations/claude_code/managed_settings/configuration. The result of each is `*anthropic.BetaClaudeCodeManagedSettingsConfiguration`.

**`New` is undefined on `Apps.ProjectTagKeys`.** If the goal is a new value for an existing key, call the nested service: `Apps.ProjectTagKeys.Values.New(ctx, projectTagKeyID, params)` posts to /v1/organizations/apps/project_tag_keys/{project_tag_key_id}/values and returns `*anthropic.BetaProjectTagValue`. `Values.List(ctx, projectTagKeyID, params)` sends GET to that path and returns `*pagination.PageCursor[anthropic.BetaProjectTagValue]`.

**You cannot find how to regenerate a webhook endpoint's signing secret.** The operation has its own method and path:

```go
// body is an anthropic.BetaOrganizationWebhookRegenerateSigningSecretParams
secret, err := client.Beta.Organization.Webhooks.RegenerateSigningSecret(ctx, webhookEndpointID, body)
```

It sends POST /v1/organizations/webhooks/{webhook_endpoint_id}/regenerate_signing_secret and gives back `*anthropic.BetaOrganizationWebhookEndpointSigningSecret`.

**A webhook `Get`, `Update` or `Delete` call is missing an argument.** All three need a context, the `webhookEndpointID` string and a params struct, even the read and the delete. They target /v1/organizations/webhooks/{webhook_endpoint_id} with GET, POST and DELETE in that order.

**The result of `Webhooks.Delete` will not assign to an endpoint variable.** `Delete` returns `*anthropic.BetaDeletedOrganizationWebhookEndpoint`, which differs from the `*anthropic.BetaOrganizationWebhookEndpoint` that `Get` and `Update` return.